`client.models.retrieve()` in the Anthropic Python SDK fetches the metadata of a single Claude model from the Models API. It takes the model ID as its argument and returns a model object whose fields are read as attributes. Two of those fields identify the model: `id` holds the string used in API calls, and `display_name` holds the readable name. For Claude Opus 4.8 the call and its values look like this:

```python
m = client.models.retrieve("claude-opus-4-8")
m.id                 # "claude-opus-4-8"
m.display_name       # "Claude Opus 4.8"
```